**Acting on `workflow_run.status_running`**

`workflow_run.status_running` is the cue, in Claude Managed Agents (beta), to display a workflow run as running. A workflow run executes a program the agent wrote to coordinate many agents. The event comes when the run begins its work, which can be a while after `workflow_run.created`, and it comes again each time the run resumes from a pause at the session's budget. Do not count on it after an interrupt, because a resume in that case might not send it.